# Handover memo for an incoming primary owner

You are taking over as primary owner of our Claude Enterprise organization, so requests for Enterprise Admin API keys will come to you. You can select any scope (permission) on a key. Organization owners are limited to Compliance API scopes on keys for their own organization and must ask you for the rest.

**Audit keys.** Nobody but you can create a key with `read:org_audit`. Before you do, know the five things it can call:

1. All read endpoints of Admin API user management
2. All read endpoints of the Compliance API
3. All Plugins API `GET` endpoints
4. All Connectors API `GET` endpoints (in beta)
5. The IP allowlist read endpoint (in beta)

**Where you create a key.** Our organization belongs to a parent organization, as is normal for Claude Enterprise, and a parent can hold several linked organizations. Most scopes apply only to the organization the key is created in. Compliance API, group, and audit scopes are the ones able to reach further. Even so, a new `read:org_audit` key covers just the organization you create it in, so tell the requester not to expect data from the other linked organizations.

**Role changes.** `write:members` lets a key change member roles and create invites, with one catch. Moving someone to the `managed` role, or inviting them with it, also requires `write:rbac_groups` on the key. The same two scopes are needed when an invite assigns groups.